Adding `slack_channel_id` to the channel list request of the Claude Tag API makes it look up one channel. The name is `slackChannelId` in Java, `slackChannelID` in PHP, and `SlackChannelID` in C# and Go. Such a request doesn't page: the cursor and any valid limit are ignored, and no cursor comes back. The API is a beta for Claude Enterprise organizations only. In Python, with Slack's own IDs:

```python
client = anthropic.Anthropic()

result = client.beta.organization.claude_tag.slack_channels.list(
    slack_workspace_id="T01ABCD2EFG",
    slack_channel_id="C01ABCD2EFG",
)
```